**Notifications, titles and bells from a hook with no controlling terminal**

Sending a desktop notification, setting a window title or ringing a bell is possible for a Claude Code hook even when it has no controlling terminal. Release 2.1.141 enabled this by extending the JSON that a hook outputs with one new field, which is called `terminalSequence`.